At a car dealership, a kiosk assistant requests trade-in valuations that take several minutes. An automated test checks that every response in which Claude pauses for a valuation has a sentence such as "I'll check back shortly," and the test fails intermittently.

The test expects something that the Claude API doesn't promise. With async tools, on a model that supports them, Claude pauses by calling the wait tool:

```json
{ "type": "tool_use", "id": "toolu_02", "name": "wait", "input": { "timeout_seconds": 120 } }
```

Text that Claude writes before such a call doesn't always reach the application as a `text` block. The kiosk's code and its tests should therefore treat that block as optional. To detect the pause, they can look for a `stop_reason` of `tool_use` and a `tool_use` block named `wait`, and then answer the call with an ordinary `tool_result`.